**Reading the model from an agent version on Bedrock**

*Question:* My code treats `model` as a plain string when it reads the agent versions list from Amazon Bedrock. Am I reading it wrong?

*Answer:* Going by the example response, yes. For the beta List Agent Versions endpoint of Claude Managed Agents on Amazon Bedrock (`GET /anthropic/v1/agents/{agent_id}/versions`), the example shows `model` as an object with an `id` field, so the model identifier sits one level down. These are the relevant fields of a `data` item:

```json
{
  "archived_at": null,
  "model": {
    "id": "us.anthropic.claude-sonnet-5-5"
  },
  "resource_arn": null
}
```

While fixing the parser, allow for null values too, since that same example item shows both `archived_at` and `resource_arn` as null.